`BetaManagedAgentsAutoPolicy::with()` takes no arguments and produces the `auto` permission policy for a Claude Managed Agents agent toolset. Under this policy a tool call can pause for the application's approval. The object is passed as `permissionPolicy:` to `BetaManagedAgentsAgentToolsetDefaultConfigParams::with()`, whose result becomes the toolset's `defaultConfig:`. All three beta classes sit in `Anthropic\Beta\Agents`, and the code targets Claude PHP SDK 1.0.0 or later.

```php
use Anthropic\Beta\Agents\BetaManagedAgentsAgentToolset20260401Params;
use Anthropic\Beta\Agents\BetaManagedAgentsAgentToolsetDefaultConfigParams;
use Anthropic\Beta\Agents\BetaManagedAgentsAutoPolicy;

$toolset = BetaManagedAgentsAgentToolset20260401Params::with(
    defaultConfig: BetaManagedAgentsAgentToolsetDefaultConfigParams::with(
        permissionPolicy: BetaManagedAgentsAutoPolicy::with(),
    ),
);
```